**Managing a single Bundle Domain in the Claude Tag API**

In the beta Claude Tag organization API, a Bundle groups what Claude can be given in Slack: Plugins, GitHub repositories, credentials, and domains. A Bundle Domain is one entry through which a Bundle allows or blocks requests to hosts. After such an entry exists, it has its own address, built from the identifier of its Bundle and its own identifier, and three operations share that address:

```
GET    /v1/organizations/claude_tag/bundles/{bundle_id}/domains/{domain_id}
POST   /v1/organizations/claude_tag/bundles/{bundle_id}/domains/{domain_id}
DELETE /v1/organizations/claude_tag/bundles/{bundle_id}/domains/{domain_id}
```

The GET request is called Get Bundle Domain and returns one entry. The POST request is Update Bundle Domain, and the DELETE request is Delete Bundle Domain.

Update Bundle Domain changes the entry in place, so the Bundle Domain keeps the identifier it had before. The update is partial: any field that the request leaves out stays as it was, and this holds for fields nested inside `match` as well. One kind of change has an extra requirement. A request that changes `action` must also send `ports`, `methods`, and `path_patterns`, even though leaving fields out is otherwise the way to keep them unchanged.

Delete Bundle Domain removes the entry. Its effect on traffic is not fixed in advance, because the requests that the entry allowed or blocked are then decided by what else covers them. Removing an entry that blocked requests does not in itself allow them, and removing one that allowed requests does not in itself block them; the outcome follows from whatever else applies to those requests.